Film-festival programmers use an assistant running Claude Fable 5.1 to spot screening clashes. It checks venue calendars one call at a time, and the wait is long. The developer would like to batch the checks, possibly upgrade to Claude Fable 5.2 later, and keep the freedom to change cloud providers.

With programmatic tool calling, Claude writes code that calls the calendar tool repeatedly inside a code execution container and hands back only the clashes. The developer enables it in the Messages API with the code execution tool at version `code_execution_20260120` or later.

All three plans are compatible. Claude Fable 5.2, Claude Fable 5.1 and Claude Fable 5 each support the feature on all four supported platforms: the Claude API, Claude Platform on AWS, Claude Models on Google Cloud (Anthropic managed) and Microsoft Foundry (hosted on Anthropic).